When a medical emergency makes it necessary to know which treatment a participant is receiving, a blinded trial needs a way to break the blind, such as a break-the-seal envelope or a 24/7 phone line, with documentation of the event. The protocol must say whether that participant then stays in or discontinues. It also sets the timing of planned unblinding, after the primary analysis or after database lock. Anthropic's clinical-trial-protocol skill (anthropics/healthcare repository) assigns these procedures to Section 6.4.